A publisher keeps its cookbook imprint and its travel imprint in separate workspaces of one Claude Console organization. Now a single back-end job has to draft blurbs for both imprints, and Renée wants one credential that works in both places.

Among the four Claude API authentication methods, only a Developer API key can do that. It reaches either one workspace or several. The other three each give code a short-lived access token limited to a single workspace: CLI sign-in acts as the person in the workspace they selected, Workload Identity Federation acts as a service account in one workspace, and App Attest covers Messages and token counting in one workspace.

The trade-off is that a key is a secret Renée creates and sends with each request. The Console calls it an "API key" and lists it on the **API keys** page.